**Q: Where do the Sentry tokens end up in the Sentry triage Managed Agents quickstart, and how do they get there?**

They go directly into an Anthropic vault. In the Sentry triage quickstart (`managed-agents/sentry` in anthropics/claude-quickstarts), the script `oauth_setup.py` opens a browser authorization, obtains the Sentry OAuth grant with PKCE, and writes the access and refresh tokens straight to the vault. No Sentry token is placed in `.env`, passed as a command-line argument, or included in the agent prompt. The script relies on two `ant` CLI commands, shown here without arguments:

```bash
ant beta:vaults:credentials create
ant beta:vaults:credentials mcp-oauth-validate
```

The first creates the credential, and the second probes it.